**How do I stop Claude leaving scratch files all over my repo after an agentic coding run?**

Tell it to clean up after itself. Claude's latest models (Claude 4.6 and later, for example) might create temporary files for testing and iteration while coding, and a short instruction reduces how many are left behind. Add this to your prompt:

```text
If you create any temporary new files, scripts, or helper files for iteration, clean up
these files by removing them at the end of the task.
```

The wording asks for removal at the end of the task and doesn't forbid creating the files. Claude can still use them as a scratchpad while it works, which can improve results in agentic coding, and the instruction covers only what remains afterward.